Requests to Claude through Microsoft Foundry go to a host that is specific to you, under `services.ai.azure.com`, with paths starting at `/anthropic/v1/`. Written out, the pattern is `https://{resource}.services.ai.azure.com/anthropic/v1/*`, and it serves API key authentication and Microsoft Entra ID authentication alike. The first label of the hostname is the part that varies: it is the name of your Foundry resource. For a resource called `example-resource`, the host is `example-resource.services.ai.azure.com`.